**Q: Reading the StockPilot `supplier-selection` skill, I figured price, lead time and reliability all get rescaled the same way before scoring, with bigger meaning better. Did I get that right?**

Not quite. In this skill from Anthropic's StockPilot workshop, only price and lead time are normalized. Claude applies min-max normalization to them across the candidate suppliers for the SKU (the product being ordered), mapping each to the range [0,1]. On that scale 0 is best, so the cheapest price and the shortest lead time sit at 0.

Reliability is left as it is, because it is already on [0,1], and there higher is better. The scoring formula accounts for the opposite directions: it uses `1 − norm_price` and `1 − norm_lead_time`, but plain `reliability`.